Picture onboarding a brilliant colleague who retains nothing from one session to the next. Twilio's Michael Carpenter, who built the Feature Factory development system, says newcomers to serious Claude Code work are in exactly that position, and that any instruction left out of the project's instruction file will be forgotten tomorrow. For that reason he tells them to treat the file as a constitution rather than a README. The file is CLAUDE.md.